**Troubleshooting: hill-climbing reports that mislead or omit**

These entries apply to the `/claude-api hillclimb` workflow, in which a Claude app is changed and re-scored against a fixed eval each round.

**The HTML report shows a score but no latency or cost.** The report came from the lite builder, which presents only the primary metric. Guardrail, performance, `$/run` and `spend` columns are in the markdown status table. That table has a row for each round, starting from the round 0 baseline, and columns for round, one-line change, test, train, s/turn, output tokens, tool calls, `$/run` and spend. After the baseline row, output tokens, tool calls and `$/run` also show a multiplier against baseline, such as 1.4×, and a closing line gives the best round and the next change to try. Under the full viewer, the same table appears as the sortable Summary tab at `report.html#tab=summary`, one click from the diff drawer.

**The spend total looks too low.** Check whether failed attempts were left out or a running counter was used. The correct total is `sum(cost_usd)` across every `vN/results.jsonl`, the per-case results file of each round, plus the billed `usage` logged for failed attempts in each variant's `errors.jsonl`.

**`narrative.md` has become a long diary.** Someone has been appending. The file should be replaced in full once each round is scored, with the status table above a single short, model-written paragraph. That paragraph draws on every `vN/change.md` and `vN/summary.json` to say which variant wins and which changes explain it.

**A resumed session cannot tell where the run stands.** Open the full viewer's NARRATIVE panel, or `narrative.md` itself without that viewer. If kept current, it shows the run's state in one screen.